**Preparing a gateway for requests from Office**

Kenji maintains the gateway that sits between his retail company's staff and its model provider. A ticket asks him to get it ready for buyers who will use Claude in Excel, and he wants to know which gateway settings to check.

For Claude for Microsoft 365 managed from the Enterprise Admin Console, members' prompts still go to the organization's gateway, and that gateway has two requirements. First, it must accept members' tokens in this form:

```text
Authorization: Bearer
```

Second, it must allow CORS (cross-origin requests) from this origin, including the `authorization` header:

```text
https://pivot.claude.ai
```

Allowing the origin alone doesn't satisfy the requirement, so Kenji has to confirm that `authorization` is among the permitted headers. Both checks belong before sign-in from the add-in is turned on.